**I set my Claude API federation rule's token lifetime to an hour, but the tokens expire after ten minutes. What's shortening them?**

The likely cause is the remaining validity of the assertion presented at exchange time. `token_lifetime_seconds` on the Update Federation Rule endpoint replaces the lifetime of access tokens minted via the rule and accepts values from 60 to 86400 seconds, but each minted token is capped at:

```
max(60, min(this value, 2 × remaining assertion validity))
```

With a setting of 3600 and an assertion that has 300 seconds left, the cap is `max(60, min(3600, 600))`, or 600 seconds, which is your ten minutes. Raising the setting further would not help in that case. If twice the remaining validity falls under 60 seconds, the cap is 60.